**Budgeting for a switch away from `"global"`**

Changing a client's region value from `"global"` to `"us"`, `"eu"` or a single region raises the price by a tenth for Claude 4.5 and later models on Claude Models on Google Cloud (Google managed). The values `"us"` and `"eu"` select multi-region endpoints, and a single region selects a regional endpoint. Both types cost 10 percent more than global endpoints. Dedicated regional capacity has infrastructure costs, and these account for the higher price of regional endpoints.